Timing and effect are separate properties of a tool result when an application defers a slow custom tool's outcome on the Messages API. For timing, a block in the `user` message directly after the call is named the first result, and one sent afterward for the same call is named a late result. For effect, a block carrying `status: "running"` keeps the call open and is a running result; any other block closes it and is a final result. These four names belong to async tools, which work on Claude Opus 4.8 and newer models.